**Q: My Claude eval from `/claude-api build-eval` finished and I've been scrolling through `results.jsonl`. That's the output I'm meant to review, right?**

No, open `.claude/hillclimb/<flow>/report.html` instead, where `<flow>` is the name of your eval's directory. That HTML file is the deliverable of the `/claude-api build-eval` workflow, and it is the viewer where per-case detail lives. The file `results.jsonl` holds raw JSON and is only an implementation detail.

This is also why the workflow's handover message is short: it gives you the path to `report.html` (or opens the file for you) with a one-line headline, such as "baseline scores X on N cases - every row links to its transcript". Individual cases get mentioned in chat only when one or two deserve your attention first.